A math tutoring app has a home-made router. Simple arithmetic questions go out with the model's reasoning switched off, and proofs go out with a fixed token allowance for reasoning. Once the developer pointed it at `claude-fable-5-2`, both branches returned a 400 error.

On Claude Fable 5.2, adaptive thinking is always on, and the Messages API rejects both of the router's settings: `thinking: {"type": "disabled"}` and `thinking: {"type": "enabled"}` with `budget_tokens`. A valid request either leaves `thinking` out or sends:

```json
"thinking": {"type": "adaptive"}
```

Thinking depth is controlled by the effort parameter instead. Claude Fable 5.2 supports `low`, `medium`, `high`, `xhigh` and `max`, with `high` as the API default. The router can keep its two branches by choosing a lower effort level for easy questions and a higher one for proofs.